To learn how neighboring applications behave and to find dependencies before they change any code, T-Mobile's engineering teams begin by having Claude map how a system works and what it is connected to. Anthropic's article of December 17, 2026 reported that most of this mapping takes place in the terminal that engineers already use, through Claude Code. The map is called a knowledge graph.